The QuickBooks in Claude plugin can be taught how a particular business works by means of rules. For example, when a vendor always goes in the same category, the user tells Claude to remember that as a rule. Each rule must be approved by the user before it is used.